After inheriting an older iPhone app for a hotel chain, a maintenance programmer wants to know whether its Zoom support code relies on anything outdated. She finds an error-related method that the previous team wrote and wonders whether to keep it.

The app uses the Zoom Contact Center iOS SDK, and the method is `onService:error:detail:`. The iOS reference map in the partner-built Zoom plugin for Claude, in Anthropic's knowledge-work-plugins repository, carries a deprecation note on it. The method is deprecated, meaning it is marked as one to move away from, and the map names the replacement:

```
Deprecated: onService:error:detail:
Use:        onService:error:detail:description:
```

The two names match except for the final part, `description:`, which only the replacement has. She changes the app to use `onService:error:detail:description:` and reads its full declaration in the SDK headers packaged in the iOS SDK zip.